A bioinformatics lab starts a session for its pipeline-debugging agent. The session opens normally and the agent even completes a web lookup, but then everything stops partway through. No error appears, and the student on duty restarts the session three times with the same result.

The lab uses a self-hosted Claude Managed Agents server, and no worker is polling the session's environment. On a self-hosted server, sessions start even without a worker. They stall, with no error, at the first call that needs one. MCP and web tools don't need a worker, which is why the lookup succeeded and hid the problem for a while.

The lab should keep a worker polling each environment that its sessions use. When a session goes quiet without an error, the worker is the first thing to check.